If Anthropic has not enabled programs for a platform's organization, retrieving an end customer's user profile from the Claude API still returns every key in `programs`, including `cyber` and `efs` (Enterprise Frontier Safeguards), but none of them holds a status object. A single key looks the same whenever Anthropic has nothing to report about that one program. In both situations the value under the key is `null`.